Teaching Claude Code how a particular codebase works draws on several tools. For a project briefing there is `claude.md`, and for managing context there are two commands:

```
/init
/clear
```

A team's standards and best practices can be encoded in skills, plugins and sub-agents. Anthropic covers all of these in its webinar "Claude Code: Foundations".